**Anything to check in the database before I launch the new self-hosted Claude Managed Agents release on Kubernetes?** *Backup's done. I worry about our reporting jobs.*

Yes, look at `pg_stat_activity` in your database. It should show no long-running query and no long-running transaction, since either can block the migration. A reporting job still holding one open is exactly the case to catch.

This matters because of the startup order. The new release first migrates the database, meaning it changes the schema, and starts your server after that.

Run the check just before you upgrade the server chart. A patch release, where only the third number of the version changes, has no migration.